Ravi's Model Context Protocol (MCP) client shows a live status light for each notification stream it has opened. When the server closes one, he needs to know which light to turn off. MCP version 2026-07-28 supplies the answer in the `SubscriptionsListenResult`, the result a server sends when it gracefully ends a `subscriptions/listen` stream.

Its `_meta` holds `io.modelcontextprotocol/subscriptionId`, which identifies the stream being closed so the client can correlate it with the originating subscription. The same key appears on the stream's notifications. The value is the JSON-RPC ID of the request that opened the stream, and it equals the response's `id`:

```json
{
  "jsonrpc": "2.0",
  "id": "listen-1",
  "result": {
    "resultType": "complete",
    "_meta": { "io.modelcontextprotocol/subscriptionId": "listen-1" }
  }
}
```

Ravi stores each stream under its request ID and looks it up with this value.